Midway through refactoring a podcast player, Amir asks Claude for another change in Apple's IDE and gets this instead of an answer: "You've reached your rate limit, please try again later." He wonders whether his login broke or his project is misconfigured.

That message is how Claude in Xcode, powered by Claude Sonnet 4 in Xcode 26, reports that a usage limit has been reached. The same text appears for either of two limits: the one with a five-hour reset period, or the weekly usage limit. The wording therefore doesn't tell Amir which one he hit. His chats with Claude may have contributed, since usage limits are shared across all platforms. As the message says, the step to take is to try again later.